**When a token lacks `workspace:developer` in Linked billing**

An app that checks or unlinks a customer through the Claude API authenticates with a Workload Identity Federation access token for its operator service account. In Linked billing, part of the Claude Platform OAuth beta, that token has to come from a federation rule granting `workspace:developer`. If the rule withholds that scope, the request is refused just as if the credential were absent or invalid. Whether the call was `GET /v1/user_profiles/{id}` (the status check) or `POST /v1/user_profiles/{id}/unlink`, the status returned is `401`.